**Where in the sandbox do deliverables land, and how do they reach my app?**

So I'm wiring up Claude Managed Agents for the first time, and I honestly can't tell how a file made inside the sandbox gets out of it.

**Answer:** The agent writes its output files to `/mnt/session/outputs/` inside the sandbox. You fetch them through the Files API in two steps. First, list files with the session's ID passed as `scope_id` (Java: `scopeId`; PHP: `scopeID`; C# and Go: `ScopeID`). Second, download the ones you want by file ID. Filtering by `scope_id` requires the `managed-agents-2026-04-01` beta header on the list request itself, so include it on that call. Managed Agents is in beta.